**Around 10–100x: analysts no longer waiting on engineers**

A usability improvement of around 10–100x is the figure Stephen O'Brien gave for complex data transformations once Claude was part of his company's product. Before, by his account, a security analyst facing such a transformation had to consult or work with a security engineer; Anthropic's case study says the analyst now finishes it instantly. O'Brien leads the Product team at Tines, the workflow automation platform where this gain was reported.